A 3D-printing troubleshooting bot was designed from day one never to touch anything it has already sent to Claude Opus 5.5. Its author reasons that any altered history must come from a defect, and wants to hear about it at once.

Preserved thinking on the Claude API offers this. Every `thinking` block is signed against the `system` prompt, `tools` and earlier messages, and `prefix_mismatch_behavior` decides what follows when the replayed conversation differs. Setting it to `"error"`, explicitly and under the header that enables it, makes the request fail with a 400, which suits a harness where a mismatch can only mean a bug.

One condition comes first. If measurement has found a cause of mismatches that has not been fixed, such as old tool results being trimmed later, `"error"` must not run in production. Until then it belongs in CI replays.